Nnamdi, a data analyst at a utility company, wants a Python script that lets an agent pick from the many tools on his team's remote MCP server without approving each one. His first draft crashed with an unhandled exception on a failed run.

The Python Claude Agent SDK pattern below fits. The wildcard in `allowed_tools` pre-approves all tools from that server, and `auto:5` activates tool search (on-demand tool loading) when deferrable definitions reach 5% of the context window.

```python
import asyncio
from claude_agent_sdk import query, ClaudeAgentOptions, ResultMessage


async def main():
    options = ClaudeAgentOptions(
        mcp_servers={
            "enterprise-tools": {"type": "http", "url": "https://tools.example.com/mcp"}
        },
        allowed_tools=["mcp__enterprise-tools__*"],
        env={"ENABLE_TOOL_SEARCH": "auto:5"},
    )
    try:
        async for message in query(
            prompt="Find and run the appropriate database query",
            options=options,
        ):
            if isinstance(message, ResultMessage) and message.subtype == "success":
                print(message.result)
    except Exception as error:
        print(f"Session ended with an error: {error}")


asyncio.run(main())
```

Nnamdi replaces the URL with his server's. The try/except prevents his crash, since a single-shot `query()` raises after yielding an error result.